**A report first, code changes later**

Before sprint planning, the lead of a veterinary clinic's booking assistant has to estimate an upgrade from Claude Sonnet 5.5 to Claude Sonnet 5.6. Her current method is searching the codebase by hand for every API call and noting suspicious ones in a spreadsheet. She wants a list of problems, and she wants the working branch left untouched.

Claude can do this check. She gives it this command:

```text
/claude-api list what breaks moving to claude-sonnet-5-6. Don’t edit code.
```

The first sentence names the target by its model ID, `claude-sonnet-5-6`, and asks what would break in the move. The second tells Claude not to modify any code, so the run is a check only. The actual updates come afterward, following the Claude Sonnet 5.6 migration guide. Teams on a cloud platform should first check that platform's model ID and setup.